**Resending the request to make room for a late result**

Resending is the faster route for interim output with async tools on the Claude Messages API. It applies when a response was left out of `messages` and the last `user` message still holds the call's first `status: "running"` result, a block that shouldn't receive output. The application sends the request again and gets a response from Claude. After that response, it sends the interim output as a late result, meaning another `tool_result` block for the same call. Without resending, the output waits for the call's final result.